A leadership development director has a small group of mentors who teach the company's way of deciding one person at a time, and most staff never reach them. A project in Anthropic's case study on Tribe AI is close to her situation. CEO Jaclyn Rice Nelson described one of America's largest privately held companies, which has deeply codified operating principles governing its decisions and a full team of coaches who push employees to think bigger and take calculated swings. Tribe codified that judgment, previously coached individually, in a public Socratic coaching app. Nelson called it a way of democratizing access to this thinking. At the time of the interview, she said Tribe was using Claude to bring that judgment into everyday work for every employee.